The initiating-coverage report template in Anthropic's anthropics/financial-services repository structures the investment thesis as a set of pillars, each with its own title. It sketches three of them with example titles: "Large and Growing TAM" (TAM meaning total addressable market), "Differentiated Technology/Product" and "Strong Execution and Management". After those three, the template lets the author add 2-3 more pillars as needed.